**Before and after: one transcript across a compaction**

The two listings below show a travel-planning conversation on the Claude Messages API, before and after on-demand compaction (beta header `compact-2026-09-04`). In this feature the application requests a summary, and the returned `compaction` block replaces the messages it covers.

```text
Before
  user       trip request, with a map image and an itinerary document
  assistant  first plan
  system     "Quote all prices in euros", plus a per-message effort level
  user       question about trains
  assistant  answer

After
  compaction block
  user       question about hotels, with the itinerary attached again
  system     "Quote all prices in euros", plus the effort level
```

*The instruction.* The mid-conversation `role: "system"` message sat inside the summarized range, so it was summarized with everything else. Its rule about euros stopped applying when the block took over.

*The effort level.* A per-message effort level set by that message isn't carried over. Until a later message sets one, turns use the request's top-level `output_config.effort`, or the model's default when that field is absent.

*The repair.* Both come back through a new `role: "system"` message. It goes directly after the next new `user` turn, here the hotel question, and it stays in the history on every later request. Placement when recent turns are kept after the block is a separate case, as are tool changes.

*The attachments.* Images, documents, `container_upload` blocks and fetched URLs in the summarized messages are gone afterward. The hotel question depends on the itinerary, so the application supplies it again. The map is no longer needed and is left out.